**Simple mode (`CLAUDE_CODE_SIMPLE`) in Claude Code**

`CLAUDE_CODE_SIMPLE` is the name of Claude Code's simple mode, which changed in two consecutive releases. Version 2.1.49 (February 19, 2026) added the file edit tool alongside the Bash tool, allowing direct file editing in simple mode. Version 2.1.50 (February 20, 2026) made the mode also disable MCP tools, attachments, hooks and CLAUDE.md file loading, for a fully minimal experience.